**Migrating to Microsoft Foundry or Google Cloud: do citations come along?**

*Our app uses Claude's citations feature on the Claude API. We may move to another platform next quarter. Where is it available, and in what state?*

Citations, which return the document passages behind Claude's claims, is stable on each of these platforms:

- Claude API
- Amazon Bedrock
- Amazon Bedrock (bedrock-runtime)
- Claude Platform on AWS
- Claude Models on Google Cloud (Anthropic managed)
- Claude Models on Google Cloud (Google managed)
- Microsoft Foundry

Both of your candidates are covered, and on Google Cloud the status is the same for the Anthropic managed and Google managed options. The feature is also eligible for zero data retention (ZDR), with the caveat that restrictions apply to Covered Models.